The QuickDesign CLI skill, which guides Claude in generating AI media with the `quickdesign` command, names several strong signals that a user wants a spoken video: the phrases "talking-avatar", "creator says", "voiceover", "explainer" and "ad with script", or a script that the user supplies. On any of these, Claude skips the question of whether the video should be spoken or silent. It builds the script, puts it in the plan summary shown before generation, and generates with `generate_audio: true` and the quoted speech written inline in the prompt.